If you want a prebuilt worker to answer calls to tools that you implemented yourself, it must let you register the implementation. Among the prebuilt workers for self-hosted sandboxes in Claude Managed Agents (beta), the `ant` CLI worker lacks that ability. The one to choose for custom tools is the SDK worker, `EnvironmentWorker`, found in the Python, TypeScript and Go SDKs.